**Q: For totalVI differential expression in the Bio-Research plugin's workflow, I assumed any gene flagged at the 0.05 FDR level counts as significant. Is that the whole filter?**

That is half of it. The CITE-seq totalVI reference in the scvi-tools skill of Anthropic's Bio-Research plugin calls a gene significantly differentially expressed only when two conditions hold together: the `is_de_fdr_0.05` column is true, and the absolute value of `lfc_mean` is greater than 1. Because the absolute value is used, large shifts in either direction pass. A gene with `is_de_fdr_0.05` true but `lfc_mean` of 0.5 is dropped.

```python
de_sig = de_rna[
    (de_rna['is_de_fdr_0.05']) &
    (abs(de_rna['lfc_mean']) > 1)
]
```

`de_rna` is the table returned by `model.differential_expression` for two clusters.